A quality technician has approved every machine match on the plant drawing and is puzzled that nothing has been stored yet, since she is signed in under her own account. The floor-view setup in the Claude for Manufacturing daily-production-report skill needs one more answer from her: the name or role to put on the confirmation. The skill has Claude ask the user for it and never take it from the account. Its rule is "No name or role, no save". If she skips the question, Claude asks again and keeps the rows marked `proposed`, meaning not yet confirmed, until one is given. Either answer is enough, so she can reply with her name or simply with her role.